**Q: I'm new to administering Claude Tag. Where do I turn on per-agent credentials, and what do I need to hook up?**

The feature you want is Workload Authorization Grant (WAG), an open standard built on OAuth that gives each agent in Claude Tag its own short-lived credential for your systems in place of a shared API key. To start, connect your organization's OAuth authorization server in Claude Tag. The setting is under Admin settings > Claude Tag > Federated agent access, so look for the label "Federated agent access" in the menu. Anthropic announced on December 8, 2026 that WAG is in public beta for Claude Tag. Claude Managed Agents works differently: WAG is in private beta there, and you request access.